**The legacy `await elicit_more_info()` pattern**

`await elicit_more_info()` is the key line in the Python illustration of legacy in-line elicitation in Model Context Protocol (MCP) proposal SEP-2322, created 2026-02-03. Elicitation means the server asks the client for more information. Here a single process does some work, awaits the client's answer partway through the tool call, and then continues to the result. SEP-2322 says SDKs SHOULD mark this pattern as legacy or deprecated.

```python
def my_tool():
  do_work()
  await elicit_more_info()
  do_more_work()
  return tool_result
```